`get_text(response)` is a small Python helper in the Claude Cookbook guide to retrieval augmented generation (RAG), published July 2, 2024. It takes a Claude Messages API response, keeps the content blocks whose `type` is `"text"`, and joins their text into one string. The guide applies it to answers from `claude-haiku-5-5`. Its docstring gives the reason for filtering: current models may return a leading thinking block, so `content[0]` should not be indexed for the answer.

```python
def get_text(response):
    """Concatenate the text blocks of a response.

    Current models may return a leading thinking block, so don't index content[0].
    """
    return "".join(block.text for block in response.content if block.type == "text")
```